**Decision guide: is the MCP Apps quickstart the right starting point?**

An MCP App suits a tool whose output a person should interact with, such as a chart or a map. It is interactive UI that your MCP server renders inside a Claude conversation. These questions help you decide where to begin.

**Have you finished "Build your first MCP server for Claude"?** If not, do that first. The MCP Apps quickstart edits that project's JavaScript file, `server.mjs`, and extends its `roll_dice` tool.

**How much work is it?** You add roughly 50 lines to that one file and set up no build tooling. The tool gains a small view that draws every die, along with a **Roll again** button.

**Which package version fits?** The first quickstart uses the `1.x` MCP SDK, `@modelcontextprotocol/sdk`, and the `1.x` line of the MCP Apps SDK is its partner:

```bash
npm install @modelcontextprotocol/ext-apps@^1
```

Running `npm ls --depth=0` afterwards should list three packages. The MCP Apps quickstart was verified with `ext-apps` at `1.7.5`:

```text
+-- @modelcontextprotocol/ext-apps@1.7.5
+-- @modelcontextprotocol/sdk@1.30.1
`-- zod@4.6.5
```

**Do you need to see the dice on screen?** The local part of the quickstart ends before that. A command-line check shows that your server advertises the UI as an MCP Apps host expects. To see it render, you must host the server where Claude can reach it.

**Do you want something else?** To look at finished apps in Claude first, go to "Try an example MCP App in Claude Desktop". To add UI to your own production server, go to "Build your own MCP App", which has the SDK documentation and full examples.